**Keeping test runs on the sandbox account**

To make a Claude Managed Agents session work against `acme-sandbox` and not `acme-prod` when both sit behind one issue tracker's MCP URL, reference the sandbox vault alone at session creation. The reason is that a session takes one credential per server URL. Each account's vault holds its own `wag` credential for workload authorization grants (beta), and the sandbox credential's `auth` object could be:

```json
{
  "type": "wag",
  "mcp_server_url": "https://mcp.example.com/mcp",
  "aud_tenant": "acme-sandbox"
}
```